# FAQ: signing in and out of the local Microsoft 365 connector

These answers cover the local Microsoft 365 connector built into Claude Desktop on 3P, which runs on the user's device and calls Microsoft Graph directly.

**Why doesn't the app ask me to sign in each time it starts?**
Your Microsoft Entra tokens persist across restarts. They are kept on your device, where Claude Desktop encrypts them using the operating system's secure storage.

**Do two configured entries share tokens?**
No. Every entry gets a token store of its own.

**I selected Disconnect, so why is my work account still on the computer?**
**Disconnect**, in the menu on the connector's row, signs you out and erases the connector's stored tokens. If you signed in through the OS identity broker (the system account picker), the operating system manages the work or school account and keeps it. To end the sign-in, remove the account under **Accounts → Access work or school** in Windows Settings or in Company Portal on macOS, or have your sessions revoked in Entra.

**Why was I asked to sign in again after an admin change?**
An administrator may have changed `continuousAccessEvaluation`, the field that sets how long Graph tokens live and how fast they can be revoked. The new value governs tokens issued after the connector next starts, and users sign in again.

**Why wasn't a colleague prompted?**
Before Claude Desktop 4.29.0 there is no new sign-in, and the existing token is used until it expires. Selecting **Disconnect** and then **Connect** signs in again immediately.

**Does the field work on every version?**
It requires Claude Desktop 1.49585.0 or later. Earlier versions ignore it and request standard one-hour tokens, so a revocation applies only after the current token expires.